**I only want to see which settings are actually in effect for our organizations, no chat content. What's the right Compliance API permission?**

Ask for `read:compliance_org_data`. That scope serves four endpoint families: organizations, roles, groups, and effective organization settings. It goes on a Compliance Access Key, which the primary owner or an organization owner creates in claude.ai. A Console Admin API key can't carry it and gets a 403 on those endpoints.

One boundary surprises people if the project grows. Groups sit under `read:compliance_org_data`, but group members don't. Membership belongs to `read:compliance_user_data`, the same scope that covers chats, files, projects, project attachments, sessions, and users. Listing who is in a group therefore takes that separate scope.